`.previousMessageId((String) null)` is the form that the first turn of a conversation uses for cache diagnostics in the Anthropic Java SDK. No earlier Claude response exists at that point, so the id is null. The `(String)` cast is required, because the call is ambiguous without it.

```java
.diagnostics(DiagnosticsParam.builder().previousMessageId((String) null).build())
```

Cache diagnostics is a non-beta feature, so this request is sent with `client.messages()`.